**Q: A colleague told me the Evernote plugin for Claude has its own tools for notebooks, Spaces and tags, beyond the ones for notes. Is she right?**

She is right. The Evernote plugin's listing in the Claude marketplace names tools for each of those three kinds of Evernote item. For notebooks, the tools include `create_notebook`, `rename_notebook` and `move_notebook`. For Spaces, they include `create_space` and `get_space`. For tags, they include `create_tag` and `edit_tag`. The listing's feature description says that the Evernote MCP server, which connects an Evernote account to AI tools, can rename and re-parent tags and create notebooks and Spaces as your work grows.